**`vault_credential.deleted` arrived for a credential nobody touched individually. Bug?**

Most likely its vault was deleted. Claude Managed Agents (webhooks in beta) has four credential events: `vault_credential.created`, `vault_credential.archived`, `vault_credential.deleted` and `vault_credential.refresh_failed`. The archived and deleted ones have two causes each, a direct action on the credential or the same action on the vault that holds it.

Deleting a vault emits `vault.deleted` plus one `vault_credential.deleted` per credential inside. Archiving a vault follows the same pattern, with `vault.archived` and one `vault_credential.archived` per credential. Subscribe to the vault events too if you want to see the cause. For both deleted events, no object remains to fetch, so treat the event as final.